The Claude Ultra plan includes access to Claude Code, which subscribers can use for terminal-based coding workflows under one unified subscription. Ultra also comes with priority access, meaning that subscribers are among the first to experience new models, features, and products. Both benefits are part of this paid plan for individual consumers.